# Current content or one version: comparing the two Artifact downloads in the Compliance API

Anthropic's Compliance API has two endpoints for downloading an Artifact. An Artifact is either a page or site from a Claude product (Claude Code, chat and Cowork are examples) or a document made from one of Anthropic's built-in Artifact types, such as Claude Docs, Slides or Design. The `artifact_type` field on the `ArtifactListResponse` object records which of these an Artifact is.

| | Download Code Artifact Content | Download Code Artifact Version Content |
|---|---|---|
| What it returns | The Artifact's current content | The content of one version |
| IDs in the path | `artifact_id` | `artifact_id` and `version_id` |
| Delivery | Streamed as the response body | Streamed as the response body |
| `Content-Length` header | Absent | Absent |

```
GET /v1/compliance/apps/code/artifacts/{artifact_id}/content
GET /v1/compliance/apps/code/artifacts/{artifact_id}/versions/{version_id}
```

**What they share.** Both endpoints send the content itself as the response body, and both send it in chunks with no `Content-Length`.

**Where they differ.** The first request gives the Artifact as it stands now, while the second gives the single version named by `version_id`. The version download also accepts `multi_file_format=zip`. With that setting, a version that has more than one file comes back as a ZIP archive of its files. Claude Docs and Claude Sheets are excluded: the ZIP behavior does not apply to an Artifact whose `artifact_type` is `claude_docs` or `claude_sheets`.